**Maintaining a PHP site and a Ruby worker that both call Claude on Bedrock. I assumed the code would be nearly identical. What differs?**

Client setup, one argument name and text access all differ on Amazon Bedrock's `bedrock-runtime` endpoint. Anthropic's PHP SDK offers `withCredentials`, whose `securityToken` argument is the AWS session token:

```php
use Anthropic\Bedrock;

$client = Bedrock\Client::withCredentials(
    accessKeyId: getenv('AWS_ACCESS_KEY_ID'),
    secretAccessKey: getenv('AWS_SECRET_ACCESS_KEY'),
    region: 'us-west-2',
    securityToken: getenv('AWS_SESSION_TOKEN'),
);
$message = $client->messages->create(
    maxTokens: 256,
    messages: [['role' => 'user', 'content' => 'Hello, world']],
    model: 'global.anthropic.claude-opus-4-6-v1',
);
echo $message->content[0]->text;
```

The Ruby client can be created with no arguments:

```ruby
require "anthropic"

client = Anthropic::BedrockClient.new
message = client.messages.create(
  model: "global.anthropic.claude-opus-4-6-v1",
  max_tokens: 256,
  messages: [{role: "user", content: "Hello, world"}]
)
puts message.content.first.text
```

PHP spells the limit `maxTokens`, and Ruby spells it `max_tokens`. Claude Opus 4.6 doesn't support API version `2026-10-21` on Bedrock, so pin both SDKs to the last major version before it.